Outbound traffic at a container port passes through a forward proxy, and last year someone baked that proxy's certificate authority (CA) into the images connecting Claude to the berth planner. Now an update is due, and a technician is about to paste the published digests over everything in `.env`.

That would replace the customized images. In an MCP tunnel upgrade in Claude Enterprise, images with a forward proxy's CA added must be rebuilt on the new release, after it passes verification, and the new digests pinned.

On Docker Compose, the technician then looks at `PROXY_IMAGE` and `TUNNEL_CLIENT_IMAGE` in `.env` one at a time:

- An image that was just rebuilt and pinned stays as it is.
- Any other image gets the new release's digest.

Either way, only verified or self-built digests belong there, because the daily renewal also runs the image in `PROXY_IMAGE`.